Skill registration makes a plugin version's skills usable in claude.ai, and no Claude Plugins API field shows whether it completed. Failures other than `registration_pending` can also leave it incomplete. If members cannot use the skills, first rule out the version's scan and the plugin's installation settings. For an unpinned plugin, upload the same files again. For a pinned plugin, upload the files as a new version and set `served_version_id` to it, since neither an upload nor setting the version already served registers anything while the plugin is pinned.